Taras is a freelance technician who helps a small cosmetics shop with its software. The owner wants to manage her Horoshop (Хорошоп) store from chat in Claude, and she asks him a simple question: which outside address does the plugin connect to?

The plugin in question is Store Manager for Horoshop by MakeBox, and its Claude marketplace listing answers under the heading "What's included." The plugin includes a connector named Makebox Horoshop, which is the part that links to an outside service, and the address it connects to is ua.makebox.ai. Taras can give the owner both the name and the address. If the connector later reports an error, the plugin's connect-horoshop skill explains what a connector error means and how to add or replace the store connection.